A ticket-tagging job that moves to Claude Sonnet 5 (`claude-sonnet-5`), Claude Opus 5 (`claude-opus-5`) or Claude Haiku 5.5 (`claude-haiku-5-5`) gets adaptive thinking by default, even if its Messages API requests never mention thinking. When the job needs no thinking, the request can opt out. For Claude Opus 5 and Claude Haiku 5.5, the opt-out goes with an `effort` level of `low`, `medium` or `high`, set in `output_config`. On each of the three models, the opt-out is the `thinking` parameter with the value `{"type": "disabled"}`.